How many rows a time bucket contains in the legacy Claude Enterprise token usage report depends on grouping. Leave out `group_by[]` and a bucket with usage yields exactly one combined total. Add a dimension and the bucket yields a row for each group, but only for its top 100 groups, so a dimension with more distinct values is not reported exhaustively. A bucket with no data has zero rows either way. The rows live in each bucket's `results` array from the Claude API's `GET /v1/organizations/analytics/usage_report`, which requires a Claude Enterprise plan and the `read:analytics` scope.